**Model Builder: what the template makes and how its work is divided**

Model Builder is a managed-agent template in Anthropic's GitHub repository anthropics/financial-services, kept in the directory `managed-agent-cookbooks/model-builder`. It builds four kinds of financial model: DCF (discounted cash flow), LBO (leveraged buyout), 3-statement, and comps (comparable companies). The result is delivered as a file artifact.

Each agent in the repository ships in two forms: a Cowork plugin that analysts install, and a Claude Managed Agent template that a platform team deploys behind its own workflow engine. Model Builder follows this pattern. It has the same source as the `model-builder` Cowork plugin, and its cookbook directory is the version meant for `POST /v1/agents`. That directory is a deploy manifest which references the plugin's canonical system prompt and skills, so there is one source of truth for both forms.

Inside the managed agent, the job is decomposed among three leaf workers, each with its own set of tools: `data-puller`, `builder` and `auditor`. The template calls this a task-decomposition split. Its inputs arrive from trusted MCPs (Model Context Protocol connections to data providers), so the purpose of the split is artifact isolation and re-verification. The governing rule is that exactly one worker holds the `Write` tool.

That worker is `builder`. It is equipped with `Read`, `Write`, `Edit` and a sandboxed `Bash`, and it has no connectors. The model it produces is saved as `./out/model.xlsx`.